**Worked example: spotting a truncated Claude API reply in Python**

The `max_tokens` parameter of a Claude API request sets an upper bound on how many tokens Claude may generate in its reply. When a prompt asks for more text than that bound allows, the reply ends early. The Claude Cookbook notebook "Sampling responses from Claude beyond the max tokens limit", published May 8, 2024, provoked this on purpose with the Anthropic Python SDK and the legacy model `claude-haiku-4-5`:

```python
import anthropic

client = anthropic.Anthropic()  # reads ANTHROPIC_API_KEY from the environment

message = client.messages.create(
    model="claude-haiku-4-5",
    max_tokens=4096,
    messages=[
        {
            "role": "user",
            "content": """
Please write five stories. Each should be at least 1000 words. Number the words to make sure you don't lose track. Make each story about a different animal.
Put them in <story_1>, <story_2>, ... tags
""",
        },
    ],
)

print(message.stop_reason)
print(message.content[0].text)
```

Step one is to ask why generation ended. The object that `client.messages.create(...)` returns has a `stop_reason` attribute for this purpose. In the notebook's run, the first `print` produced:

```
max_tokens
```

That value says Claude stopped sampling because it hit the limit set in the request. It is therefore a warning that the requested output may be incomplete.

Step two is to look at the text itself. When the first content block of the response is a text block, `message.content[0].text` holds the generated words. Printing it reveals the exact spot where the reply breaks off. In the notebook, four stories came back closed with their end tags, while the fifth stopped in the middle.